**Two mandatory numbers for a C# tool**

An addition tool needs two numeric inputs, neither of which may be missing. In the Claude C# SDK, where the beta tool runner takes care of calling tools and returning results, each input becomes a dictionary entry: the key is the parameter name, and the value is a `JsonElement` stating its type, optionally with a description. A separate list repeats the names that must be present. The dictionary is `Properties`, the list is `Required`, and both belong to `InputSchema`.

```csharp
Properties = new Dictionary<string, JsonElement>
{
    ["a"] = JsonSerializer.SerializeToElement(new { type = "number" }),
    ["b"] = JsonSerializer.SerializeToElement(new { type = "number" }),
},
Required = ["a", "b"],
```